**What does the config for Claude Code's policy helper look like, and how do I switch it off later?**

`policyHelper` is a managed setting that runs an executable to compute policy. Its value is an object with three fields: `path`, `timeoutMs`, and `refreshIntervalMs`. It is unset by default, which means no helper runs.

This `managed-settings.json` example gives the helper 5 seconds and re-runs it every five minutes:

```json
{
  "policyHelper": {
    "path": "/usr/local/bin/claude-policy",
    "timeoutMs": 5000,
    "refreshIntervalMs": 300000
  }
}
```

Both time values are in milliseconds. To turn the helper off, delete the `policyHelper` key from the source that sets it.